**A copied scheduled task is off or shows Default model**

Finding an old scheduled task switched off in Claude Desktop on third-party (3P) can follow from having made a new scheduled task in that same tab (Claude or Code) under the new configuration first. Otherwise, each task arrives on or off just as you left it. The model selection never carries over: tasks read **Default model** until you pick one. These results come from the automatic copy of earlier third-party sessions, so review both settings after it runs.